A bookstore's marketing coordinator is preparing a spring sale announcement. He wants to look over earlier sends in Klaviyo, set up a new one, attach a layout to its message, and later see how it did, all from a chat with Claude.

The Klaviyo plugin in the Claude marketplace lists five tools for campaigns:

```
get_campaigns
get_campaign
create_campaign
assign_template_to_campaign_message
get_campaign_report
```

Their names line up with his steps. `get_campaigns` and `get_campaign` are the plural and singular retrieval tools for looking at existing campaigns. `create_campaign` matches setting up the new one, and `assign_template_to_campaign_message` matches attaching a template to the campaign's message. `get_campaign_report` is the reporting tool of the group. These five belong to the 24 tools on the Klaviyo listing, which describes chatting with Klaviyo to "report, strategize, and launch faster."